**Q: I spotted Otter.ai while browsing the Claude marketplace. What does it actually do?**

Otter.ai appears in the Claude marketplace under the tagline "Unlock your meeting intelligence." What you add to Claude is Otter's MCP Server, which integrates with Otter.ai's meeting intelligence platform. The listing names three things it lets you do: search meeting transcripts, retrieve conversation records, and extract insights from them. If you want Claude to work with what was said in meetings held in Otter.ai's platform, this is the connection that gives it access. The marketplace page has an "Add to Claude" button for it.